Aisha's CI job calls Claude Code with `claude -p`, the non-interactive mode, and decides whether the step worked by checking if anything appeared on stderr. One night the authentication was missing, stderr didn't show it, and the job treated the error text as a normal answer.

The reliable signal from `claude -p` is the exit code. Claude Code exits with code 0 on success and with a non-zero code when the run fails. Errors don't all go to the same stream. An invalid flag is reported to stderr before the run starts, while some failures inside the run, such as missing authentication, print as the result on stdout.

Aisha rewrites the check in her shell script:

```bash
if claude -p "What does the auth module do?" > answer.txt; then
  echo "succeeded"
else
  echo "failed"
fi
```